Navigating and interacting with the web first became possible for Claude Managed Agents through two CLIs, Browserbase and KERNEL. Both authenticate through environment variables in vaults, as do the Notion, Ramp and Sentry CLIs. According to Anthropic, most CLIs that pass their key in an HTTP request work this way.